A car-rental desk assistant in Java has an input class with fields named `a` and `b`. Nothing in those names says that one is the base rate and the other the extras, and the developer wants Claude to read a proper explanation.

In the Java SDK's tool runner (beta), which generates each tool definition from a class, that wording comes from Jackson annotations in `com.fasterxml.jackson.annotation`. Text in `@JsonClassDescription` on the class ends up as the tool's `description`. Text in `@JsonPropertyDescription` on a public field ends up as that property's `description` inside `input_schema`.

```java
import com.fasterxml.jackson.annotation.JsonClassDescription;
import com.fasterxml.jackson.annotation.JsonPropertyDescription;

@JsonClassDescription("Add a base rate and extras")
static class RentalTotal {
    @JsonPropertyDescription("Base rental rate")
    public double a;

    @JsonPropertyDescription("Cost of extras")
    public double b;
}
```